**Q: Half our stack is Maven, half is Cargo. Dependencies for Claude Models on Google Cloud (Anthropic managed)?**

Java takes two artifacts, both at version 3.27.0. In Maven:

```xml
<dependency>
    <groupId>com.anthropic</groupId>
    <artifactId>anthropic-java</artifactId>
    <version>3.27.0</version>
</dependency>
<dependency>
    <groupId>com.anthropic</groupId>
    <artifactId>anthropic-java-google-cloud</artifactId>
    <version>3.27.0</version>
</dependency>
```

A Gradle build declares the same pair, `com.anthropic:anthropic-java:3.27.0` and `com.anthropic:anthropic-java-google-cloud:3.27.0`.

Rust takes two commands. One adds the `anthropic` crate with its `google-cloud` feature, and the other adds `tokio` with two features:

```bash
cargo add anthropic --features google-cloud
cargo add tokio --features macros,rt-multi-thread
```

The SDK client for Claude Models on Google Cloud (Anthropic managed) is in beta. It's called `GoogleCloudBackend` in Java and `google_cloud::Client` in Rust.